**Can every member's saved instructions be read through an API?**

Not since January 5, 2027. Code that reads member preferences on Claude Platform can't count on receiving saved instructions for everyone, because on that day the instructions of some members began to be withheld. The change was made to one endpoint, which had beta status at that time: the user preferences endpoint of the Compliance API.